**Claude Office add-in, Foundry via `azure_base_url`: any headers beyond the usual ones to handle at the gateway?**

Two. On the Foundry-through-gateway path the add-in also sends `anthropic-beta`, and when users sign in keylessly with Microsoft Entra ID it sends `authorization` as well. Your gateway's CORS preflight (the browser's OPTIONS check before the real request) has to allow both in `Access-Control-Allow-Headers`. Name `authorization` explicitly, because the `*` wildcard doesn't cover that header.

Allowing `anthropic-beta` in the preflight is only half the job. The gateway must also forward that header on to Microsoft Foundry, so check that no policy strips it from the upstream request.